Explicit cache breakpoints (`cache_control` markers placed by the developer) are needed in Claude API prompt caching when many independent conversations share a static prefix, or when prefix layers change at different rates. Automatic caching amortizes its cost only inside one conversation and, used alone, can be a pure surcharge. In Anthropic's cookbook worked example, one explicit breakpoint on the static system prefix roughly halved cost per task across a queue of independent tasks. Agent loops are served robustly by that breakpoint combined with top-level automatic caching for the tail.